A valuation consultant has a finished workbook on his screen and ten minutes to judge whether the numbers are sensible. The final checklist of the dcf-model skill in Anthropic's financial-services repository ends with five validation items for a discounted cash flow (DCF) model. Operating expenses (OpEx) must be based on revenue, not on gross profit. Terminal value should make up 50-70% of enterprise value (EV). Terminal growth must be lower than the weighted average cost of capital (WACC). The tax rate should fall between 21% and 28%. The file should be named in the pattern `[Ticker]_DCF_Model_[Date].xlsx`. If the consultant finds terminal value at 85% of enterprise value, or operating expenses calculated from gross profit, the model fails the skill's validation and needs another look before it goes out.